**Seeing every Zoom API request and response while debugging**

When a Zoom integration misbehaves, a log of every outgoing call and its reply shows what was sent and what came back. The partner-built Zoom plugin for Claude, in Anthropic's knowledge-work-plugins repository, suggests such a log in its testing guide. Outgoing lines start with `->` and carry the method in uppercase plus the URL. Incoming lines start with `<-` and carry the status plus the URL.

```javascript
console.log(`-> ${config.method.toUpperCase()} ${config.url}`);
console.log(`<- ${response.status} ${response.config.url}`);
```

The first statement belongs in `axios.interceptors.request.use`, which must return `config`, and the second belongs in `axios.interceptors.response.use`.